# Decision Guide: Full Document in the Prompt, or RAG?

An application built on the Claude API can pass document content to Claude in two ways. It can include the entire text in the prompt, or it can use Retrieval Augmented Generation (RAG), which breaks documents into chunks (smaller pieces of text) and sends only the pieces most relevant to the question. RAG is designed for documents too big to fit in one prompt.

**Does the document fit?** Prompts have a hard length limit. A document that exceeds it cannot be included whole, and this is the case that RAG addresses.

**Is the prompt very long even though it fits?** Claude becomes less effective with very long prompts, so fitting under the limit does not settle the question.

**Do cost and speed matter?** Bigger prompts are more expensive and slower to process. RAG is especially valuable when an application needs to optimize for cost and performance.

**How much material is involved?** Very large documents and multiple documents are the other situations where RAG is especially valuable.

**Can the team take on the extra work?** RAG adds two components that a full-document prompt does not need: a preprocessing step that chunks the documents, and a search mechanism that finds the "relevant" chunks for each question.

No single answer applies to every project. RAG involves many technical decisions and more effort than placing everything in a prompt, so developers need to analyze whether its benefits outweigh that complexity for their particular application.